**At what level do I attach permissions for Claude Models on Google Cloud (Anthropic managed)? I went looking for a per-workspace place to add our app's service account.**

Attach them to the Google Cloud project. IAM roles for Claude Models on Google Cloud (Anthropic managed) are granted there, and a granted role applies to every workspace in that project. This binding gives a service account the Claude User role, which lets it call the API:

```bash
gcloud projects add-iam-policy-binding my-project-id \
  --member="serviceAccount:my-app@my-project-id.iam.gserviceaccount.com" \
  --role="roles/claude.user"
```

Swap in your own project ID and service account address. Changing the project's IAM policy requires permission to do so, and a new grant can take a moment to apply.